Ten minutes after retiring a former tenant organiser's logins, the developer of a neighbourhood tool-lending agent lists everything again and cannot find the entry. She had deliberately picked the option that keeps records, and now suspects that she wiped it by mistake.

The record still exists. In Claude Managed Agents (beta), a vault is the collection of credentials for one end user, and `POST /v1/vaults/{id}/archive` purges its secrets while retaining its records. List calls for vaults and for credentials exclude archived records by default. To include them, pass this on the list request:

```
include_archived=true
```

With it, the organiser's vault shows up in the results, which are paginated and ordered newest first. The same parameter works when listing credentials. A vault or credential that was deleted rather than archived does not return, because delete is a hard delete that retains no record.